"List a contract whose agent failed as not covered" is half of a system prompt instruction for dynamic workflow runs in Claude Managed Agents (beta). It makes any gap visible in the results. The other half keeps the run going when a single agent fails. In full:

```text
One agent failing must not fail the run. List a contract whose agent failed as not covered.
```

The agent writes the workflow from its prompt, so the instruction shapes how the run treats failures. For another domain, replace "contract" with the item being processed.